**Our feedback on spreadsheets ends up scattered across email and chat, and I lose track of it after a few days away. Is there anything in Rockhopper for catching up on the discussion?**

Catching up on discussion is one of the uses listed for Rockhopper MCP, the Claude marketplace integration that connects your governed files to an AI assistant. It lets you read, reply to and resolve comment threads on a file in one place, instead of hunting through email and chat. Four tools deal with comments: `add_comment`, `get_file_comments`, `reply_to_comment` and `resolve_comment`. The threads are those on files enrolled in your Rockhopper workspace from Microsoft OneDrive, SharePoint or Google Drive.